**Decide on credentials before the session starts**

Planning a Claude Managed Agents (beta) session includes listing the MCP servers and outside APIs the agent will authenticate to, then identifying the vaults (credential stores) that hold those secrets. The timing matters because there is one opportunity to attach them, namely session creation. Adding a vault afterward through an update is not yet supported, and such a request is rejected. The field that carries the attachment at creation is `vault_ids`.